**If I click through the Connect workload wizard without touching anything, what scope and lifetime does my rule end up with? Am I stuck with them?**

The Claude Console wizard prefills these values for the Workload Identity Federation rule it creates:

```
oauth_scope=workspace:developer
token_lifetime_seconds=600
```

You aren't stuck with either. Both can be adjusted in the wizard when a workload needs a different scope or lifetime. The `workspace:developer` scope grants the same access as a workspace API key.

Watch the lifetime if you also create rules through the API. A request that omits `token_lifetime_seconds` gets the API default of 3,600 seconds, so the wizard's 600-second starting value is the shorter of the two.